Two sisters compare notes over dinner. One pays for her own Claude Max subscription and found that a connected server's skills were already enabled. The other uses Claude through her employer's Team plan, signs in with /login, and sees nothing of the kind.

Their plans explain the difference. Skills over MCP, the beta feature announced on November 24, 2026, lets an MCP server deliver skills alongside its tools. It is on by default on Pro, Max, and Ultra plans, so the Max subscriber had nothing to enable. For Team and Enterprise members who sign in with /login, it is off until an admin, specifically an Owner, turns it on. The second sister needs to ask an Owner of her organization to enable it.